**Q: I just wrote my first MCP server and something's off. Where do I even begin looking?**

Begin with the MCP Inspector. It is an interactive testing UI for Model Context Protocol servers, and it should be your first stop when debugging. The Inspector is transport-agnostic, so it connects to servers that use stdio as well as servers that use Streamable HTTP. Once connected, you can invoke the server's tools, prompts and resources yourself and watch the notification stream as the server responds.

Two other aids work at different levels: your server's own logs, and the developer tools of the MCP client, most of which expose logs and connection state. Turn to those after you have tried the server in the Inspector.